**Q: We're often in a rush. In Claude for Manufacturing, can I say "build it and go straight to the price" and skip the design confirmation?**

That phrase alone does not do it. In Chain 1, Gate 3 is where the estimator confirms the part model or operation list. The plugin's `approval-gates.md` says a request like yours, or "same as last time," made before the model or operation list was on screen is generic continuation and not a Gate 3 yes. There is a permitted route, though. An estimator may explicitly override and quote on the unconfirmed model or operation list. The override is recorded along with who gave it, and every hour it produced is labelled unconfirmed.